`ingest/<payer>/fetch.js` is the script that Claude writes when a payer's claims sit behind an internal API, following the LOAD-CLAIMS guide of the anthropics/healthcare fraud-detection skill. It paginates through the API's results and writes them as ndjson. Claude first asks the user for the endpoint, the authentication and one example request, and afterwards treats the script's output as a flat file.